**Provisioning Claude Desktop on Windows without Intune**

Some organizations distribute Windows software with a tool other than Intune and still need Claude Desktop on third-party (3P), the app running in third-party inference mode, available to every user of each device. Because the `.msix` package needs administrator rights, the step has to run either as the system account or in an elevated PowerShell session. The command takes the `-Online`, `-PackagePath` and `-SkipLicense` parameters and is named `Add-AppxProvisionedPackage`:

```powershell
Add-AppxProvisionedPackage -Online -PackagePath <path to .msix> -SkipLicense
```